```text
fallbacks: Input should be a valid array
```

A Claude API request using server-side fallback, the beta that retries refusals on another model, receives this 400 `invalid_request_error` in two cases. In the first, it sets `"default"` together with the `server-side-fallback-2026-06-01` beta; send `server-side-fallback-2026-07-01` or switch to a list. In the second, the value is some other string; send `"default"` or a list of entries.